To keep documentation from rotting, and to give the codebase something that works like a system prompt, the founder of Elisa, a project that won a Claude Code hackathon, relies on two devices described in a Code with Claude session listing on claude.com. The first goal is met with a staleness table. The second is met by placing a CLAUDE.md file in each level of the directory tree. Both appear in the session about keeping Claude Code architecturally coherent at roughly 10,000 lines of code daily.